Before handing over a data dashboard, an analyst named Kwame wants a short Python script that always runs his team's security review. His first attempt phrased the request in prose and hoped Claude would choose the right instructions. Those instructions are an Agent Skill stored in `.claude/skills/security-check/SKILL.md`, and the Python Claude Agent SDK (`claude_agent_sdk`) can dispatch a skill directly when the prompt is a slash followed by its name. The script loops with `async for`, looks for a `ResultMessage` with the subtype `success`, and reads its `result`:

```python
import asyncio
from claude_agent_sdk import query, ClaudeAgentOptions, ResultMessage


async def main():
    async for message in query(
        prompt="/security-check", options=ClaudeAgentOptions(max_turns=10)
    ):
        if isinstance(message, ResultMessage) and message.subtype == "success":
            print(message.result)


asyncio.run(main())
```

Python spells the turn option `max_turns`, and Kwame passes 10 through `ClaudeAgentOptions`.